**A status line program that runs too long**

Ten seconds is as long as Claude Desktop on third-party (3P) lets the status line program run. A program that exceeds it is stopped, and the organization's text above the message box goes away with no error shown to the user. A line that returns once a later turn finishes or the app gets focus again needs no repair. The timeout is recorded in `main.log` as a `sessionStatusLine` entry reading `was stopped after 10 seconds`.